**Since the label came out of Purview, it's verified, right?**

*I figured Anthropic asks our Microsoft tenant for each file's classification.*

That isn't where the values come from. For the Microsoft Purview sensitivity labels shown in the Claude Compliance API, Anthropic reads the label values out of the uploaded file. That's why there's no setup in Microsoft Purview and nothing to turn on. The feature is in beta for Claude Enterprise organizations, and some organizations don't get labels.

Because the values are stored in the file, anyone who can edit the file can change or remove them before uploading it. A label in the `purview_sensitivity_labels` field tells you what the file carried at upload, which may not be what it carried earlier.